`work.data.id` is the session ID on a self-hosted Claude Managed Agents work item, while the top-level `work.id` identifies the work item itself. An orchestrator that launches a container per session maps them to different variables, shown here in Python:

```python
env = {
    "ANTHROPIC_SESSION_ID": work.data.id,
    "ANTHROPIC_WORK_ID": work.id,
    "ANTHROPIC_ENVIRONMENT_ID": work.environment_id,
}
```

The environment ID comes from `work.environment_id`. `ANTHROPIC_BASE_URL` has no field on the work item in this mapping and is simply passed through to the container.